A hackathon organizer's script gives Claude sponsor tools in a Slack channel for one weekend and currently discards whatever comes back. On Monday the access has to be removed again.

The tools are a Claude Tag Bundle, a named set of access, and the response to attaching one is the Bundle target, the record of that attachment. For a channel it has `type`, `id`, `slack_channel_id` and `created_at`:

```json
{
  "type": "slack_channel",
  "id": "btgt_011CZkZpBv9yQd6wKhAr8MnU1CZkZwPd5fSj8tMxUr3ZcH",
  "slack_channel_id": "slch_011CZkZmRt4vNq8sHbYw2KdX",
  "created_at": "2026-10-19T16:21:44Z"
}
```

The script should save `id`, because detaching takes it together with the Bundle's ID, as in the Python SDK:

```python
import anthropic

client = anthropic.Anthropic()

client.beta.organization.claude_tag.bundles.targets.delete(
    "btgt_011CZkZpBv9yQd6wKhAr8MnU1CZkZwPd5fSj8tMxUr3ZcH",
    bundle_id="capp_011CZkZjLP1cWxj5EtMmdgbq",
)
```

Detaching removes only that attachment, and access through others remains. The Claude Tag API is in beta for Claude Enterprise organizations only.